At startup, a subtitle translation tool is supposed to print the Claude models it can see, which spares support staff from guessing. Its developer assumes the call streams results asynchronously and writes a loop that the C# compiler refuses:

```csharp
await foreach (var m in client.Models.List()) { Console.WriteLine(m); }
```

In Anthropic's C# SDK, `client.Models.List()` returns a `Task<ModelListPage>`. A task is something to await once, and it is not directly async-enumerable, so `await foreach` cannot consume it. The working order is to await the task, which yields the page, and then run an ordinary `foreach` over the page's `Items`:

```csharp
var page = await client.Models.List();
foreach (var m in page.Items)
{
    Console.WriteLine(m);
}
```

`Items` holds a single page of results. If the tool must cover every page, the developer iterates with `await foreach (var m in page.Paginate()) {...}` on the awaited page.